**Answering customer questions from articles, with citations**

A chatbot that answers from help center articles and cites them needs the articles and the question in the same request. One working layout uses two consecutive user messages: citation-enabled documents first, the question second. In this Python example for the Claude API, `title`, `body` and `QUESTION` are strings, and `system_prompt` describes the support role.

```python
documents = [{
    "type": "document",
    "source": {"type": "text", "media_type": "text/plain", "data": body},
    "title": title,
    "citations": {"enabled": True},
}]
response = client.messages.create(
    model="claude-sonnet-5-5",
    max_tokens=2048,
    system=system_prompt,
    messages=[
        {"role": "user", "content": documents},
        {"role": "user", "content": [{"type": "text", "text": f"Here is the user's question: {QUESTION}"}]},
    ],
)
```

The Claude Cookbook's Citations notebook uses this pattern, with one block per article.